Ten minutes before leaving for a flight, a sales manager posts a request for an account briefing in the team channel. She wonders whether the job will stall, and whether a teammate can take over.

Claude Tag reacts to her message and posts a short note saying it has started. It then continues without her, so she doesn't need to stay online. Because she is working in a channel, anyone in it can join the thread to add context or adjust Claude's plan. If the account executive knows about a call from yesterday, he can reply with the details. The whole exchange stays in the thread, which means any teammate can pick up where she left off.